**My `navigate` method receives `example.com` with no `https://`. Why?**

*My URL policy adds the scheme before checking the host, so I expected the fixed URL to arrive in my driver. This is the beta browser toolset in Anthropic's Python SDK.*

The policy's fix doesn't carry over. A `navigate` URL from Claude can lack a scheme, and your `navigate` receives it as Claude wrote it. Add the scheme there as well, using the same test as the policy (the function that allows or refuses URLs), so the browser opens the URL that was checked:

```python
import re

SCHEME_PREFIX = re.compile(r"[a-z][a-z0-9+.-]*:", re.IGNORECASE)
with_scheme = url if SCHEME_PREFIX.match(url) else f"https://{url}"
```

Apply it to actual URLs only, since `input.url` can also be `"back"`, `"forward"`, or `"reload"`. TypeScript drivers need the same step.